**A colleague insists every Workload Identity Federation scope starts with `workspace:`. Is that right?**

Only three of the five do. On Claude Platform, a federation rule's `oauth_scope` decides which Claude API endpoints the minted access token can call, and it takes one of these values:

- `workspace:developer`: all non-administrative endpoints in the rule's workspace.
- `workspace:inference`: the inference endpoints in the rule's workspace.
- `workspace:manage_tunnels`: the MCP tunnels API.
- `org:admin`: the Admin API, apart from a few requests.
- `flagged_messages:read`: the Safety Cases API endpoint that reads a flagged message from any workspace in the organization.

Your colleague is missing the last two. Both `org:admin` and `flagged_messages:read` also require the rule's service account to hold the `admin` organization role.